Team and Enterprise are the two Claude plans on which members can share a plugin they uploaded or created with colleagues in their organization. On both plans the capability is generally available in Claude apps, according to Anthropic's changelog. The feature that carries this availability is called plugin sharing.